# An AI system's lifecycle and the review each stage receives

Under the `aia-generation` skill, found in the AI Governance plugin of Anthropic's claude-for-legal repository, the content of an AI impact assessment depends on how far the system has progressed. Claude is instructed to ask at intake: "Is this system (a) proposed and not yet built, (b) in pilot, (c) live in production, or (d) live and scaled?"

**(a) Proposed.** The system receives a design review, which asks whether it can be built safely.

**(b) Pilot.** The design review remains, and a "before you scale" gate joins it.

**(c) Live in production.** The assessment looks in two directions. A retrospective impact check asks whether the system has caused harm, and a go-forward review accompanies it.

**(d) Live and scaled.** Everything above applies, plus a remediation plan if issues are found. The skill's reason is that "you can't just turn it off."

Two companion questions are asked alongside stage. The scale question seeks a rough count of individuals affected per month or year and the length of time the system has run. The history question asks, "Has it been assessed before? Has it produced decisions that were challenged, appealed, or reversed?"

The same intake also gathers evidence on accuracy and failure. Claude asks what error rate is known or estimated and what testing has been carried out. It asks whether a wrong output is surfaced, logged and corrected. Bias testing has its own question, which covers both whether it was done and which demographic groups it was run against.